Developers who reach Claude through Microsoft Foundry, Claude Platform on AWS, Amazon Bedrock (bedrock-runtime included), Claude Models on Google Cloud (Google managed or Anthropic managed), or the Claude API directly all have a stable feature for letting Claude reason before it replies. That feature is thinking. On data handling, thinking qualifies for zero data retention, abbreviated ZDR, with the condition that Covered Models are subject to restrictions.